Which entry should a developer list when a city-transit helper must reach an agency's main site, its docs site and its API site? She has tried three spellings in `allowed_domains`, the tool field that limits where Claude's web tools may go, and each behaved differently.

On the Claude API, an entry's reach depends on how specific it is:

- `example.com` covers subdomains automatically, including `docs.example.com`.
- `docs.example.com` limits results to that subdomain, so `example.com` and `api.example.com` are left out.
- `example.com/blog` matches anything after that path, such as `example.com/blog/post-1`, but only for web search.

The bare domain is therefore the one entry that reaches all three sites. The path form carries a trap when the same list is reused for web fetch. That tool compares the domain only, and an entry containing a path never matches a web fetch URL. Give web fetch entries without paths.